The `appscreens` skill shares its name with the AppScreens plugin in the Claude marketplace. It accepts three kinds of starting material: real app captures, a repository brief or an existing project. From any of these it makes editable screenshots for the App Store and Google Play. Its stated uses include screenshot creation, feature-release updates and reference-based redesigns.